With the breached link to its crop-sensor database shut down, an agricultural data startup is eager to move on to cleanup. The link was an MCP tunnel in Claude Enterprise, now archived, but the host that ran it could be exposed and the startup has other tunnels.

Two cases require a check of each tunnel before the response continues:

- An Owner's account could also be compromised. Secure that account first.
- A cluster or host could be exposed, and the tunnel's page showed "Use connect tokens for this tunnel" or a **Beta token**.

The startup's page showed a **Beta token**, so the second case holds. In that case, a tunnel on a release before 3.0.0 is handled differently: the team asks its Anthropic account team for the check and revokes no certificate until then.